**Controlling whether members can publish to a Claude organization**

An Owner of a Claude Team or Enterprise organization may want to allow or block members from adding their own work to the organization's library, or to hold each submission for approval. A single control handles these choices, and it applies to skills and plugins alike. To find it, open **Organization settings**, go to **Policy**, and look for the setting named **Publishing**.